Which day a plant's numbers belong to depends on when its production day starts, and that moment is often the start of first shift instead of midnight. Since every number is assigned to a day on this basis, the answer outweighs the other shift and day questions asked during onboarding. That ranking comes from `time-config.md`, a reference file in the Claude for Manufacturing plugin, which calls it the "single most consequential answer" there.